The `maxRetries` request option counts the retries that follow the first try of a Claude API request in the Anthropic PHP SDK. When it is left unset, the SDK retries certain errors up to two times, which makes three attempts in all. Setting it to `0` on the client switches automatic retries off, and a larger number such as `5` on one call raises the retry count for that request.

```php
use Anthropic\Messages\Model;
use Anthropic\RequestOptions;

$client = new Client(requestOptions: RequestOptions::with(maxRetries: 0));

$result = $client->messages->create(
    maxTokens: 1024,
    messages: [['role' => 'user', 'content' => 'Hello, Claude']],
    model: Model::CLAUDE_OPUS_5_6,
    requestOptions: RequestOptions::with(maxRetries: 5),
);
```